**When the OTLP headers helper script doesn't run in Claude Code**

The **OTLP headers helper script**, set on the **Telemetry & updates** page of the Enterprise Admin Console, supplies headers for the telemetry that Claude Code in the terminal sends. If the script doesn't run, for example because it fails the checks that Claude Code makes beforehand, telemetry isn't stopped. Claude Code still sends it, but without the script's headers. The developer can run `/status` in Claude Code to see the reason. This applies where the console manages Claude Code in the terminal.